Imagine a report that a Go service references in Claude messages for only 24 hours. The service can request that lifetime at upload to the Claude Files API, then read `ID` and `ExpiresAt` from the returned metadata. The setting is fixed at upload, accepts 3,600 to 7,776,000 seconds, and does not guarantee deletion. On Claude API Go SDK 1.65.0 or later, with no beta header, the field is `ExpiresInSeconds`.

```go
report, err := os.Open("report.pdf")
if err != nil {
    log.Fatal(err)
}
defer report.Close()

temporary, err := client.Files.Upload(ctx, anthropic.FileUploadParams{
    File:             anthropic.File(report, "report.pdf", "application/pdf"),
    ExpiresInSeconds: anthropic.Int(86400),
})
```